**Adjusting how aggressively a platform moderates with Claude**

A binary verdict gives an application only two outcomes for each post. Teams that want control over how aggressive their moderation is can have Claude sort content into several tiers of risk. For example, a platform might block high-risk queries automatically and send users who accumulate many medium-risk queries to human reviewers. Both the automated filtering and the flagging for review are handled by the surrounding system, which acts on the score returned through the Claude API. The approach is known as moderation by risk levels, and Anthropic's Python function `assess_risk_level` demonstrates it.